**Our proxy reads Claude's raw stream and only keeps the content deltas. Which event must we stop discarding to record token usage and why the reply ended?**

Keep `message_delta`. In a Claude Messages API stream it carries updates that apply to the message as a whole, and it contains both the `stop_reason` (why Claude ended its turn) and the usage information. Its name resembles `content_block_delta`, but that event delivers the incremental content for each token or chunk.

Over raw HTTP the stream uses Server-Sent Events, and the event looks like this:

```
event: message_delta
data: {"type":"message_delta","delta":{"stop_reason":"end_turn"},"usage":{"output_tokens":12}}
```

Note the layout: `stop_reason` is nested inside `delta`, while `usage` sits beside it. If you use the TypeScript SDK, `await stream.finalMessage()` gives you the complete message, including `stop_reason` and `usage.output_tokens`.